A visual artist, Noor, streams a heavy generative animation into Zoom sessions from her Windows laptop as a virtual camera. Viewers tell her the motion looks choppy, far from the smoothness she aimed for.

The Zoom plugin's Windows Send Raw Video example (anthropics/knowledge-work-plugins) covers this under "Frame Rate Too Low". It gives the cause as frame generation being slower than the frame rate, and the fix as optimizing frame generation or reducing the resolution. Its send loop shows why: each frame gets a budget of `1000 / m_fps` milliseconds, and the loop sleeps only for whatever time remains after generating and sending.

```cpp
auto elapsed = std::chrono::steady_clock::now() - startTime;
auto sleepTime = frameInterval - elapsed;
if (sleepTime.count() > 0) {
    std::this_thread::sleep_for(sleepTime);
}
```

When drawing overruns that budget, fewer frames go out each second. Noor can speed up her rendering or step down among the supported resolutions of 90p, 180p, 360p, 720p and 1080p.